The optional `budget` field of a session create request in Claude Managed Agents sets a hard spend ceiling for that one session. The platform prices what the session consumes at public list rates and stops issuing new model requests once the total reaches the ceiling. The field is create-only: if a session was created without `budget`, a later update that tries to add one fails with a 400. With the Python SDK, it is passed to `client.beta.sessions.create`, and the amount is in cents, so `"500"` is $5.

```python
session = client.beta.sessions.create(
    agent=AGENT_ID,
    environment_id=ENVIRONMENT_ID,
    budget={
        "type": "limit",
        "max_list_cost": {"amount": "500", "currency": "USD"},
    },
)
```